`get_campaign_performance` is where the marketing-campaigns skill of the commerce-agents merchant agent tells Claude to get a campaign's spend, revenue, return and status. The figures must be fetched in the current conversation. Claude is then to read them against the goal the operator stated. If the operator has stated no goal, the skill says to ask what the campaign was for before calling it good or bad.